**Is detaching a Bundle a complete cutoff?**

*A team is handing off a project, and I want Claude to stop using their repository in that Slack channel. One detach call should revoke everything, right?*

Not necessarily. In the Claude Tag API (beta, Claude Enterprise organizations only), a Bundle is a named set of access, and each attachment to a channel or workspace is a Bundle target. Detaching removes exactly one target.

Two things can survive it. First, Claude keeps the Bundle's access through any other attachment. If the same Bundle is also attached to the channel's workspace, the repository stays usable in that channel. Second, sessions that are already running might keep the Bundle's plugins and instructions. Check where the Bundle is attached before you treat the access as revoked.